Priya is on call for a ticket-booking site when an outage alert arrives during dinner. She wants to mark the problem as seen, leave a note for colleagues and find out which escalation routes exist, without leaving her conversation with Claude.

The Better Stack plugin for Claude lists incident tools whose names match those steps. Its marketplace page says the agent can respond to incidents in natural language, and the tool list includes these four:

- `acknowledge_incident`
- `create_incident`
- `create_incident_comment`
- `available_incident_escalation_policies`

Going by the names, Priya's three needs line up with `acknowledge_incident`, `create_incident_comment` and `available_incident_escalation_policies`. The remaining tool, `create_incident`, is named for opening a new incident. Since the plugin works through natural language, Priya states her request in ordinary words once Claude is connected to her Better Stack data.